`ANTHROPIC_WEBHOOK_SIGNING_KEY` is the environment variable that holds the secret for verifying Claude Managed Agents (beta) webhook deliveries. In the Rust SDK, `Client::from_env()` reads the secret from it. A client built that way can then check a delivery's signature and timestamp with a call that takes only the raw body and the headers.

```rust
// client was built with Client::from_env()
let event = client.beta().webhooks().verify(&body, &headers)?;
```